**I control my server. Which headers should I send so my Zoom Meeting SDK Web app gets SharedArrayBuffer, and is there a catch?**

The method recommended by the Meeting SDK Web reference in the partner-built Zoom plugin, from Anthropic's knowledge-work-plugins repository, is Cross-Origin Isolation. Add these two headers to all responses from your server:

```
Cross-Origin-Opener-Policy: same-origin
Cross-Origin-Embedder-Policy: require-corp
```

They enable SharedArrayBuffer, the shared-memory web API that Zoom uses for advanced features. The reference describes this approach as the industry standard and says it works across all browsers. The catch is that it may break third-party iframes or content served without CORS headers.